Where should a re-read of the Activity Feed start when the Compliance API's Security posture endpoint shows an attestation that your stored activities do not cover? If you hold any activity for that security control, start from the newest one. With none stored, start from the attestation's `attested_at`, including that instant. The same `attested_at` starts the 15-day clock for a late activity to arrive. It also joins the control in the key of the stand-in record you may then store, which the daily check calls a row 10 placeholder after its decision-table row.